**Proven** is the status that the Claude Console shows for a domain after you add the TXT record it gives you to your DNS and click **Check**. For Sign in with Claude OAuth apps (beta), that status extends from the domain to its subdomains, so proving `example.com` also covers `auth.example.com`. The domain stays proven afterward. Start early, because a DNS change can take up to 48 hours to take effect.